**`user.tool_result` and `agent.tool_result` on the Bedrock thread stream**

`user.tool_result` and `agent.tool_result` are two event types that can each carry the result of a built-in tool call on the Stream Session Thread Events endpoint (`GET /anthropic/v1/sessions/{session_id}/threads/{thread_id}/stream`), part of the Claude Managed Agents beta on Amazon Bedrock. Because a built-in tool's result may show up under either type, a client reading the stream needs handling for both.